**Why specific requests and a short CLAUDE.md save money on GitHub**

Fewer turns mean less spending when Claude works from a pull request or issue comment, and a precisely worded `@claude` request is what lets Claude need fewer of them. Issue templates contribute by supplying background before the work begins. The project guidelines file, `CLAUDE.md`, is read on each run, which is the reason to keep it brief. These practices cut both runner minutes and token usage for the Claude Code GitHub Action, the integration that runs Claude Code in GitHub Actions workflows.